**Q: A colleague told me Claude Data dashboards are internal only. We work with an outside agency, and I'd like to send them our signups dashboard. Am I stuck taking screenshots?**

Your colleague is mistaken. Work made in Claude Data can be shared outside your organization as well as with people inside it. The dashboard starts private to you, so open it and click "Share" when you want others to have it.

One distinction matters here. Without live sharing, a shared dashboard loads its data through each viewer's own connections. Live sharing, a beta feature that shows viewers results from your connections instead, is described as being for people in your organization. Sharing an artifact externally and live sharing are therefore two separate things.